**I'm new to the Anthropic Python SDK and have `client.messages.create()` working. What do I change to get the text piece by piece?**

Keep the same arguments, pass them to `client.messages.stream()` inside a `with` block, and loop over `stream.text_stream`, which hands you the reply a few words at a time. The client created by `anthropic.Anthropic()` picks up your key from the `ANTHROPIC_API_KEY` environment variable.

```python
import anthropic

client = anthropic.Anthropic()
question = (
    "Explain what a load balancer does, "
    "in three short paragraphs."
)

with client.messages.stream(
    model="claude-opus-5-5",
    max_tokens=1024,
    messages=[{"role": "user", "content": question}],
) as stream:
    for text in stream.text_stream:
        print(text, end="", flush=True)
```

On each pass through the loop, `text` contains the next few words from Claude Opus 5.5. In a real app, swap `print` for whatever call writes text to your user's screen.